**Choosing which processes fall under Claude Code's tool memory cap**

Bash, PowerShell, and Monitor tool commands cannot be exempted from the tool memory cap, the memory limit that Claude Code can apply on Linux and WSL. Other kinds of processes can be. To leave particular kinds out, list them separated by commas, for example `mcp` or `lsp`. To cap nothing beyond those three command types, use `all-new`; to put every kind under the cap, use `none`. The variable that accepts these values is `CLAUDE_CODE_TOOL_MEMORY_CGROUP_EXCLUDE`, available in Claude Code v2.1.246 or later.

```bash
export CLAUDE_CODE_TOOL_MEMORY_CGROUP_EXCLUDE="all-new"
```